An application that lets users choose among Claude models can look up what each one supports by calling the Claude API. A change on March 18, 2026 made this possible by adding capability information to two responses. Requesting `GET /v1/models/{model_id}` for a specific model, or `GET /v1/models`, started to return `max_input_tokens`, `max_tokens` and a `capabilities` object. These endpoints make up the Models API.